**Testing against an address that was never reachable**

A network engineer at a manufacturer knows that the company firewall already drops traffic to `1.1.1.1` from every pod. She wonders whether the startup check on her Claude Code self-hosted runners proves anything by finding that address unreachable.

Her runners use the self-hosted Agent Proxy (public beta) on Kubernetes. Their `wait-for-egress-rule` init container holds the runner back until the egress rule blocks outside addresses and the proxy answers. One of its tests is this:

```bash
! connects 1.1.1.1 443
```

Here `connects` is the container's helper function that tries a TCP connection to a host and port. She tries `1.1.1.1` on port 443 from a pod outside the egress rule. If that pod can't connect, she replaces `1.1.1.1` in the init container with an address that such a pod can connect to on port 443.